**One Slurm job for a whole Claude Science chat**

A single Slurm job can host all of a chat's code on a cluster connected to Claude Science with remote control, which keeps data loaded between steps. Ask Claude to run the chat's code that way. The job draws on your allocation until it has sat idle for half an hour or hits its time limit. That limit is 8 hours unless you ask for a different one.